**Curbing a habit of spelling out the obvious**

A code-review tool on Claude Sonnet 5 might attach lengthy explanations to every small comment. Extra prompt instructions can prevent this particular form of verbosity. A list of prohibitions, or samples of bloated comments marked as bad, usually works less well than including a comment written at exactly the brevity the tool should have. Such a demonstration of the desired concision is called a positive example.